create-test-run is a skill in the Testing plugin in the Claude marketplace, which connects Claude to the Kobiton mobile testing platform. The skill creates a Kobiton test run from either a test case or a test suite, and afterwards offers to monitor that run. When a user supplies only partial details, or nothing more than a test case id, the skill directs Claude to fill in the rest with sensible defaults.